**`last_results`, `add_response` and `add_results` (Python, Claude async tools)**

`last_results` is a dict, keyed by `tool_use_id`, that tracks the tool results sent since Claude's last stored response in a Messages API async tool loop. `add_response` appends the assistant message only when its content is non-empty, and then clears the dict. `add_results` pops the last message if the dict already has entries, updates the dict, and appends one `user` message holding all its values.

```python
last_results: dict[str, ToolResultBlockParam] = {}


def add_response(content: list[ContentBlock]) -> None:
    if content:
        messages.append({"role": "assistant", "content": content})
        last_results.clear()


def add_results(results: list[ToolResultBlockParam]) -> None:
    if last_results:
        messages.pop()
    for result in results:
        last_results[result["tool_use_id"]] = result
    messages.append({"role": "user", "content": list(last_results.values())})
```